**Code review: a team setup script for Claude Code MCP servers**

The script under review replaces an MCP server on developers' machines. The server arguments are elided.

```bash
claude mcp remove example
claude mcp add --scope managed ...
```

**Comment 1, on `--scope managed`.** This line will always fail with `Cannot add MCP server to scope: managed`, and `claude mcp add-json` fails the same way. That scope contains the servers an organization supplies through the `managedMcpServers` managed setting, which Claude Code reads from managed settings alone. If the goal is to reach every user in the organization, put the server in `managedMcpServers` in the deployed managed settings. Otherwise choose a writable scope: `local`, `user`, or `project`. Dropping the flag selects `local`.

**Comment 2, on running while other Claude Code processes are open.** They may keep `~/.claude.json` locked. An add or remove waits roughly 10 to 20 seconds for the lock, then quits without writing and reports that the server "was not saved to" or "was not removed from" the file. Raise the wait, in milliseconds, to as much as a minute:

```bash
CLAUDE_CODE_CONFIG_LOCK_WAIT_MS=60000 claude mcp remove example
```

Claude Code ignored this variable before v2.1.318.

**Comment 3, on sandboxes and permissions.** The same error appears when `~/.claude.json` is read-only or protected by a sandbox. In that case make the file writable and rerun the command, or run it outside the sandbox.

**Comment 4, on trusting the success message.** Before v2.1.283, `claude mcp add`, `claude mcp add-json`, and `claude mcp remove` reported success even when the change never reached `~/.claude.json`. On those versions a clean run of this script doesn't show that the file changed.